**Q: The rtl-chat skill in Rtl Chat Fixer only handles replies written purely in Arabic or Hebrew, correct?**

No, that is too narrow on two counts. The skill named rtl-chat, which is included in the Rtl Chat Fixer plugin on the Claude marketplace, is meant to keep Claude's chat responses properly formatted for right-to-left (RTL) text in Hebrew, Arabic, Persian (Farsi), Urdu and other RTL languages, according to the plugin's listing. Its language coverage therefore goes beyond Arabic and Hebrew. Nor is it limited to single-language replies: the listing says the skill applies especially when RTL text is mixed with English or other left-to-right (LTR) content, for example an Urdu answer that contains English terms.